A governance report matches each Claude Enterprise chat to its organization's settings using the field named `organization_id` on both sides. The join returns no rows, even though the records clearly belong together.

In the Compliance API, that field name carries two formats. On Activity Feed, chat and project records, `organization_id` is `org_`-prefixed, the form that most other Anthropic APIs use. In the effective organization settings response, which reports the settings in force for one organization, `organization_id` is the bare UUID with no prefix.

The developer fixes the join by reading `organization_uuid` from the chat record and comparing it with the settings response's `organization_id`. Both equal the `uuid` from List organizations. The change also removes a dependency on a deprecated field, since `organization_id` is deprecated on chat and project records in favor of `organization_uuid`.